**`created_at` on a compliance activity**

`created_at` is the timestamp field on an activity in the Claude Compliance API feed. In the example response of `GET /v1/compliance/activities`, it is a JSON string rather than a number:

```json
"created_at": "2019-12-27T18:11:19.117Z"
```

That value has a year-month-day date, a `T` separator, a time with three fractional-second digits, and a trailing `Z`. The example activity carrying it has the type `abuse_decision_received`.